SSH setup in the Code part of Claude Desktop became stricter in v6.28899.2 (2026-11-19). It doesn't connect to a Linux, macOS or Git Bash host whose login wrapper, `ForceCommand` or startup file drops or changes the first line that setup's first command prints. A banner printed before that line doesn't cause the refusal. To see what came instead of the expected line, check `ssh.log` on the local computer.